A nightly reporting job at a small publishing house stopped working this morning. Tomás, who maintains it, finds that every call it makes to the Claude API is refused. A colleague mentions that she cleaned up old credentials yesterday.

The symptom fits a key that was revoked through the Claude API's Revoke API Key endpoint, `POST /v1/organizations/api_keys/{api_key_id}/revoke`. Once a key is revoked, two things follow: its `status` becomes `archived`, and any request that uses the key is refused.

Tomás asks whether the cleanup can be reversed so that the job runs again with the same key. It cannot. Revocation is permanent and can't be undone, so the archived key will not come back, and the reporting job has to be given a different, working API key.